**Getting the token needed to disable a federation rule for a workspace**

Before disabling a federation rule for a workspace through the Claude API, a caller needs an `org:admin`-scoped OAuth access token, and there are two ways to get one. The token can come from a workload identity federation rule, or from logging in with the scope requested on the command line:

```bash
ant auth login --scope org:admin
```

Either route supplies the credential for Remove Federation Rule Workspace, an endpoint that does not accept Admin API keys.